Refusals, fallback, and fallback credit are three related parts of how Claude Platform deals with refused requests. A refusal is the Claude API response to a request that is refused. Fallback lets another model take over that request. Fallback credit is redeemed through a credit token, which a refusal can have under defined conditions. Their fields, rules, and limits are documented in reference form, so a developer can look up the details of whichever part an integration touches.